A mobile developer allowed `Cd(~/code/*)` in his Claude Code settings. Running `/cd` to `~/code/app` worked, yet `~/code/app/src` was refused, and so was `~/code` itself.

`Cd` rules set which directories `/cd` can move the session to, and once an allow rule exists the target must match one. His single `*` stands for exactly one path segment. These patterns show the differences:

| Rule | Matches | Does not match |
| - | - | - |
| `Cd(~/code/*)` | `~/code/app` | `~/code/app/src`, `~/code` |
| `Cd(~/code/**)` | `~/code` and any directory under it | directories outside `~/code` |
| `Cd(**/node_modules)` | any `node_modules` directory at any depth under the current directory | `node_modules/pkg` |

Changing his allow rule to `Cd(~/code/**)` covers all three directories that he tried.